Two tickets sit in the backlog of a podcast-editing startup that uses Claude for show notes: "create our own encryption key" and "make the key mandatory for future workspaces." A developer wants to close the second one first, since it looks quicker.

The order matters in Enterprise Frontier Safeguards (EFS), a beta feature of Claude Platform. If **Policy for new workspaces** requires a customer-managed key or customer-owned bucket before one is registered or added, no one can create a workspace that keeps Sealed Safety Data: the prompts, responses, and model reasoning encrypted in Anthropic's format.

So the developer creates the key in the startup's key management service, opens the Claude Console's Data retention page, selects **Organization**, and registers it under **Encryption keys**. Only then does he require it in the policy. A bucket likewise gets added first.